AWS CloudTrail, through its data events, supplies the audit log for Skills API requests on Claude Platform on AWS. The Skills API is the set of endpoints under `/v1/skills` that manage Agent Skills and their versions. On this platform the requests are audited with the cloud provider's own logs, and an organization has to turn on CloudTrail data events to use them for that purpose.